Late on a Friday, a load test in the staging copy of a real-estate listing generator keeps calling the Claude API, and the on-call developer wants to cut off staging's access while production keeps serving customers. Both copies run on Google Cloud and authenticate without stored keys.

How easily he can do that depends on how Workload Identity Federation was set up. A federation rule binds matching Google-signed identity tokens to an Anthropic service account so they can be exchanged for access tokens. Adding a separate rule for each environment, such as production and staging, lets him revoke one without affecting the others.

The rules can share the same federation issuer, `https://accounts.google.com`, since that one issuer covers Cloud Run, Compute Engine, Cloud Functions, App Engine, and GKE with Workload Identity. He can create rules through **Connect workload** on the Claude Console's Workload identity page or through the Admin API.